Synthesize-research, a skill in Anthropic's product-management plugin for turning user research into structured insights, asks Claude to keep two kinds of evidence apart: what users say and what users do. The first kind is stated preference and the second is behavioral data. The skill ranks them, holding that behavioral data is the stronger evidence of the two.